**Getting MCP tunnel setup to use a CA that you created**

To have a Claude Enterprise MCP tunnel on Docker Compose work with your own certificate authority, an Owner first helps you add that CA to the tunnel. The files `ca.crt` and `ca.key` go into `data/own-ca` with mode 0400, and the directory has mode 0700. Owner and group are 65532 for all of them. The setup component finds the directory once `docker-compose.yaml` has `--ca-dir=/data/own-ca` where `--register-ca` used to be. Then run `docker compose run --rm -T setup`. The `ca.key` in the directory where you generated it belongs in your secrets manager afterward, while the deployed copy stays because setup depends on it.